**If my MCP App is already expanded and Claude calls another tool, does it stay put?**

Not always. Claude opens a new view, a separate rendered instance of an MCP App's UI, for each new tool call. When that new view supports the `fullscreen` display mode, it can replace a view that is already open outside the conversation. The rule depends on where the open view is:

- **Full screen:** the new view can replace it, whichever connector the open view came from, as long as the new view starts within 15 seconds of when Claude starts to load it.
- **Side panel:** the new view replaces it only if both views came from the same connector.